**Can an agent inside a workflow run launch its own workflow? I'd like a tree of runs in Managed Agents.**

No, runs don't nest. In Claude Managed Agents, where dynamic workflows are in beta, a workflow is a program an agent writes to run many agents, and each of those agents works in a session thread belonging to the run. An agent in one of those threads has no ability to start a run.

Starting runs is reserved for the agent on the session's primary thread. That agent can have several runs open side by side, 10 at once by default, and can start any number of them over the session's life.